A single test machine under Tomasz's desk has been running his colleagues' remote Claude Code tasks for a week, and now the whole engineering department wants to use the setup. As the platform engineer, he needs to know what a production rollout covers.

His setup is a Claude Code self-hosted environment, which runs cloud sessions on hosts the organization operates through programs called runners. It is in public beta on Team and Enterprise plans and off by default. Deploying it to production involves three areas:

- **Security hardening** of the deployment.
- **Network egress**: runners poll `api.anthropic.com` over outbound HTTPS, and no inbound connectivity from Anthropic is required.
- **Git credentials**: a runner clones from and pushes to the git host over HTTPS or SSH, using credentials that the deployment provides.

Anthropic's Claude Code documentation provides Kubernetes and Compose recipes that Tomasz can start from, along with known issues and troubleshooting.